Third parties never receive a Claude user's identity data for advertising, marketing, or any other purpose that has nothing to do with verification and compliance. Apart from cases where the law requires Anthropic to respond to valid legal processes, the information goes no further than the user, Anthropic, and its fraud prevention partners. This is how Anthropic limits sharing of the data from identity verification on Claude.